**The `{"INVALID_JSON": ...}` wrapper feels like ceremony. What do I actually gain from it?**

Two things, although the Claude API does not demand it. The `content` of a tool result is free to be something other than JSON. The wrapper is useful when fine-grained tool streaming (`eager_input_streaming: true`) hands you tool input that fails to parse, because the server never validated it:

```json
{
  "INVALID_JSON": "<the unparseable input you received>"
}
```

First, placing the raw string under a single key makes it unambiguous to Claude that your application received invalid JSON. Second, the original input survives intact, so you have it for debugging. Serialize the object to a string with a JSON library and send it as the `content` of a `tool_result` whose `is_error` is `true`.